The office manager of a small physical therapy practice is on a Claude Team plan. Staff sometimes discuss patients in Slack, and he hopes to add Claude while fencing off the clinical channels by name. Claude Tag, Claude working in Slack channels, should not be deployed in that workspace. A Team plan offers name-based blocked channel patterns, while the per-scope switches that enable Claude Tag only in approved workspaces or channels are an Enterprise-plan capability. Team plans also can't enable HIPAA. When protected health information (PHI) may be present in a workspace and the organization is on Team, the guidance is to leave Claude Tag out of that workspace. On any plan, Claude Tag is not a HIPAA-eligible service under Anthropic's Business Associate Agreement, and PHI should not be submitted to it.